Before a semiconductor company in his fund's portfolio announces results, a portfolio manager wants three things on one page: what the Street expects, which numbers matter most on the day, and how the picture looks if things go well, as expected, or badly.

Anthropic's `anthropics/financial-services` repository covers this with the `earnings-preview` command in its equity-research plugin. The command instructs Claude:

```
Load the `earnings-preview` skill and build a pre-earnings analysis with consensus estimates, key metrics to watch, and bull/base/bear scenarios.
```

Each of his three needs maps onto a named part: consensus estimates for market expectations, key metrics to watch, and bull, base and bear scenarios for the optimistic, central and pessimistic cases. The command and the skill it loads share the same name. Per the repository's README, the result is a draft and not an investment recommendation.